**Locating the Excel demo agent's instructions and dependency list**

*Excel agent in claude-agent-sdk-demos. Which file tells it how to behave, and which one has the Python deps?*

Both are in the `excel-demo/agent` folder of anthropics/claude-agent-sdk-demos. `CLAUDE.MD` holds the instructions for the Excel Agent, and `requirements.txt` lists its Python dependencies. The dependency list is the file pip reads if you ever need to reinstall the packages into the `.venv` virtual environment:

```bash
source .venv/bin/activate
pip install -r requirements.txt
```